**Q: We have a server in `managedMcpServers`, and that already keeps repo and user MCP servers out of Claude Code. So we never need another setting, do we?**

Plan on needing one. In Claude Desktop on 3P (third-party deployments), a server in `managedMcpServers` does block MCP servers from users' and repositories' Claude Code files, but that holds until January 6, 2027, at the earliest. Before then, update all devices to a version that has the `strictPluginOnlyCustomization` key (19.56994.0 or later), and then set it:

```json
{"strictPluginOnlyCustomization": ["mcp"]}
```

With this value, Claude Code connects no server from a repository's `.mcp.json` or sub-agent files, or from a user's Claude Code files. Claude Code managed settings usually win without `parentSettingsBehavior: merge`.